**Mistakes that stop the server and mistakes that don't**

Some errors in the egress gateway and MCP settings of self-hosted Claude Managed Agents prevent the server from starting. Others are valid settings that produce a narrower result than the operator meant. The egress gateway is the route by which sandboxes reach public hosts.

**The server doesn't start when:**

- An egress setting such as `egress.allowed_hostnames` or `egress.swap_header_names` is set and `egress.gateway_enabled: true` is missing.
- One host is listed in `mcp.allowed_hostnames` twice, once alone and once as `host:port`.

**The setting is valid, but does less than expected, when:**

- *A port was added to an egress entry.* Changing `api.example.com` to `api.example.com:8443` in `egress.allowed_hostnames` permits port 8443 only. The portless form was what allowed 443 for `https` URLs and 80 for `http` URLs. Entries are exact hostnames, and the setting has no default.
- *A header list was written without `Authorization`.* `egress.swap_header_names` names the request headers in which the gateway can put a credential's value. A custom list takes the place of the default, so a list that holds only `X-Api-Key` leaves `Authorization` out. Name both:

  ```yaml
  egress:
    swap_header_names:
      - Authorization
      - X-Api-Key
  ```

  This fragment belongs in a block that also has `gateway_enabled: true` and the gateway's required settings.
- *The result limit was lowered.* `mcp.max_result_bytes` caps the bytes of one MCP tool result that a session keeps, and the server drops everything past the cap. The setting accepts nothing below `1024`.
- *The result limit was raised.* The default is `8388608` (8 MiB). A higher value doesn't admit larger responses, since the server refuses any response over 8 MiB.